**Q: Where should EFS live if a company holds Legacy ZDR plus a BAA: the org it has now, or a fresh one?**

A fresh one. When a company has both Legacy Zero Data Retention (ZDR) and a Business Associate Agreement (BAA) with Anthropic, it should use Enterprise Frontier Safeguards (EFS, in beta) in a new organization. A warning comes with this: don't confirm that your current organization is free of protected health information (PHI). That applies to both places where you could give the confirmation, the Verification Portal (Anthropic's site for applying to programs) and your account team. The rule is for companies with both arrangements together.